Waiting a long time for one complete reply from the Claude API exposes a Go program to dropped connections, since certain networks might cut a link that stays idle. The outcome can be a failed or timed-out request with nothing returned from Anthropic. In the Anthropic Go SDK, the setting that creates this exposure is a high `MaxTokens` value used without streaming, which is best avoided. Longer-running requests are better candidates for the streaming Messages API, `client.Messages.NewStreaming()`.